**Q: Moved our plugin marketplace to an admin-only directory so nobody can edit the hooks. Now Claude Code refuses to register the marketplace. The plugin also has Node dependencies. Missing steps?**

Two things are left to handle in that setup. First, the refusal: if your organization restricts marketplaces with `strictKnownMarketplaces`, the marketplace directory has to be on that list. Declaring it in the managed `extraKnownMarketplaces` setting doesn't replace that, and without the list entry Claude Code won't register the marketplace.

Second, the dependencies are your job. When the plugin holding the hook needs Node.js packages, install them yourself in the plugin's folder inside the marketplace directory.